A person in an Enterprise organization may find that the Claude for PowerPoint add-in will not work with a deck even though its label is not one of the blocked ones. One cause is that Claude could not read the deck's label at all. Refusing presentations with unreadable labels is part of Microsoft Purview sensitivity label blocking, which is available on Enterprise plans and has this effect only when it is turned on.